Dana runs qualitative research at a furniture retailer and spends weeks scheduling customer calls. While reading the Anthropic Education Report "How people check Claude's work", dated 2026-09-10 and published on Claude Academy, she wondered how many staff researchers it had taken to talk with 129 people.

The conversations were run by Anthropic Interviewer, a qualitative interviewer powered by Claude. It interviewed the Claude Academy participants under its standard consent flow and asked what discernment looks like when they work with Claude. In this report, discernment concerns the accuracy and relevance of AI outputs. Participants told stories about recent work, including how they vetted Claude's quality and accuracy.

When Dana describes the study to her team, the accurate wording is that Anthropic Interviewer, powered by Claude, conducted the interviews, and that all of the data is self-report.